**Q: We send Claude Code traffic through an LLM gateway. I've always just exported the variables in my shell profile. Good enough for background agents?**

Not reliably. If you route Claude Code through an LLM gateway and use background sessions (the ones managed in agent view, opened with `claude agents`, a research preview), put the gateway variables in the `env` block of a settings file instead of exporting them in your shell. Background sessions then read them along with the rest of their settings.

```json
{
  "env": {
    "ANTHROPIC_BASE_URL": "https://gateway.example.com"
  }
}
```

The URL above is a placeholder for your gateway's address. A gateway `ANTHROPIC_BASE_URL` that exists only as a shell export is forwarded to a background session in just a few specific cases, so some sessions can end up without it.